**Postman-style client has an "API key header" field. Does my CLI token go there?**

*Total newcomer. My HTTP tool lets me fill in `x-api-key` for the Claude API, and the only secret I have is the token from signing in with `ant auth login`. A secret is a secret, right?*

Not for the Claude API, which treats the two credential types differently. The `x-api-key` header is only for API keys. What the `ant` CLI gave you at login is an access token, and it travels as a bearer token in the `Authorization` header. Leave the `x-api-key` field empty and set `Authorization` to the word `Bearer`, a space, and the token.

In a shell, that header looks like this:

```bash
-H "Authorization: Bearer $(ant auth print-credentials --access-token)"
```